**Q: The BigQuery connector for Claude is just for standard analytics, right? Nothing beyond basic reporting?**

No, the listing pitches it as going further. The Google Cloud BigQuery listing in the Claude marketplace says users can move past standard analytics and use BigQuery's advanced features to generate higher-value intelligence. Forecasting is the example it names. The exact wording is: "Move past standard analytics and utilize BigQuery's advanced features, such as forecasting, to generate higher-value intelligence." Note that the listing attributes these advanced features to BigQuery itself, and that "such as" marks forecasting as one illustration of them. This fits the listing's tagline, "BigQuery: Advanced analytical insights for agents."